When a new customer turns out to be ineligible for Enterprise Frontier Safeguards (EFS), the company offering EFS on Claude Platform prepares another workspace before serving them. EFS stays off in it, while Human Review, Anthropic's team review of safety monitoring findings, stays on. If the workspace uses a model that requires 30-day data retention, it needs storage run by Anthropic, which the Claude Console offers as the **Anthropic managed** card.